Midway through a large renaming job that touches hundreds of files at once, Claude Code hands Claude this refusal for one operation, and Noor, who maintains an open-source library, wonders whether her permission settings were reset:

```text
its permission check expired before it ran (too many concurrent file operations). Retry.
```

The message isn't about her rules changing. Claude Code checks a path against its permission rules, keeps a record of the approval, and confirms the path again when the tool opens the file or starts a search. With many file operations running simultaneously, Claude Code evicted that approval record before the tool used it, so it refused the operation.

Retrying is the fix, because a retry runs a fresh permission check. Claude sees the refusal as the tool result, so Noor usually doesn't have to step in. This message doesn't appear on versions before v2.1.251.